**Why the manifest separator is not a bare ampersand**

XML files cannot hold a lone `&`, and the Claude for Outlook manifest is XML. An administrator adding the client ID of the organization's own Entra app to a manifest URL therefore writes the separator as `&amp;`. A downloaded manifest may carry a version other than the one below, which is expected. A correctly edited line, with `graph_client_id` appended inside the quotation marks, reads:

```xml
<bt:Url id="Taskpane.Url" DefaultValue="https://pivot.claude.ai/?m=outlook-1.0.0.5&amp;graph_client_id=YOUR_CLIENT_ID"/>
```